The six target platforms that a Claude cost-optimization pass tells apart are the first-party Anthropic API, Claude Platform on AWS, Claude Models on Google Cloud (Anthropic managed), Bedrock, Vertex and Foundry. Feature availability varies among them. Identifying which one the code targets therefore filters the list of cost levers down to those that are possible for that project.